**Q: Does Anthropic need to hear from us about a compromised MCP tunnel, or is this purely internal? We're on Claude Enterprise, and one token wouldn't revoke.**

Anthropic needs to hear from you. Contact your Anthropic account team, and include that failed revoke in the report, along with any other revoke that failed when the Owner worked through the archived tunnel's **Setup tokens** and **Connect tokens**.

The investigation draws on two sets of logs. One is the tunnel stack logs that the engineer saved at the start of the response, in `~/tunnel-logs.txt` plus a separate file for each further install or project. The other is your MCP servers' own logs. Review both for activity that you don't recognize.